Lena maintains automation scripts for an online shop. After one bad value in her settings, a `claude -p` run ignored her hooks and her deny rules together, although she had touched neither.

Claude Code distinguishes two outcomes on stderr. When a settings file does not load, nothing in it is in effect: hooks, permission rules and sandbox settings all drop out, though environment variables it already set can stay. When only entries are skipped, the rest of that source keeps working. Lena hit the first case, with a string where `cleanupPeriodDays` expects a number.

To recover, she fixes every listed problem and starts Claude Code again. Settings sent with `applyFlagSettings`, which appear in the list as SDK inline settings, are the exception: those are sent again instead.